Control over which certificate authorities (CAs) a Claude Enterprise MCP tunnel trusts can stay in someone's hands after the install has finished. A person who holds a certain credential is able to put a new CA on the tunnel or revoke an existing one, and only revocation or expiry ends that ability. The credential is the setup token. Since the deployed stack keeps running without it, engineers who chose the **Setup token** certificate option should have it revoked the moment setup passes.